"Add to project" moves a standalone Claude chat into a project. The option is in the three-dot menu ("···") next to the chat name. Choosing it opens the Move chat modal, where the user browses or searches for the correct project and clicks it to move the chat. The same dropdown menu within the chat can also remove a chat from a project or move it between projects.